The `cmd` modifier group in Claude Code keybindings consists of `cmd`, `command`, `super` and `win`, which stand for Command on macOS, the Windows key on Windows and Super on Linux. Claude Code detects this group only in terminals that report the Super modifier. Examples are terminals that support the Kitty keyboard protocol or xterm's `modifyOtherKeys` mode. Most terminals do not send the modifier at all, so `ctrl` or `meta` is the choice for a binding that has to work in every terminal.